A brand manager at a regional bank attends so many meetings that she can't recall where the new tagline was settled. She wants to know which ones an automated search would bother to open.

For Granola, the AI notepad for meetings, the discover-brand skill in Tribe AI's Brand Voice plugin for Claude Cowork queries meetings related to "brand", "positioning" and "messaging". It lists recent meetings and filters for customer-facing calls, and it searches for strategy sessions and brand planning meetings. Meetings with key stakeholders, such as marketing leads and executives, are also targets, along with recurring series like weekly brand syncs and marketing standups. When both Granola meeting notes and Gong sales call transcripts are available, the skill cross-references the two.